**Questions operators ask about risk detection in self-hosted Claude Managed Agents**

Risk detection has Claude review the sessions of agents on your self-hosted server and report risky behavior.

*Which sessions does a check send for review?*
Your server sends each new or changed session to Claude together with the agent's setup. Findings come back to the server, which pauses agents with several high-risk sessions if automatic pause is on, and then passes results and alerts to your team.

*Do I have to wait for the daily check?*
No. Clicking **Run check** in the console on your server starts a check immediately.

*Will an agent I build next month be reviewed?*
It will if you turned risk detection on for all agents. That setting is a best practice for exactly this reason: later agents are picked up automatically.

*Which model performs the reviews, and who is charged?*
Claude Haiku 5.5 does the reviewing, called through your inference provider. The cost of checks falls on your organization.

*If I delete a session, does its review go away?*
It does not. Reviews live in your database and persist after the session they cover has been deleted.